A support lead at a publishing company, Tomasz, has to write help text for editors who use an internal manuscript tool built on the Claude API. He asks the developer whether a declined request will always get a second try.

It will not always get one. The tool sets the Claude API's `fallbacks` parameter to `"default"`, a beta mode that Anthropic announced on July 24, 2026. In this mode, the API retries a declined request on the fallback model that Anthropic recommends for the request's refusal category, meaning the category the refusal falls into. For categories with no recommended fallback, the refusal stands.

Tomasz therefore describes two cases in his help text. When the refusal category has a recommended fallback model, the API retries the request on that model. When it has none, the editor's request remains refused. The mode also needs the `server-side-fallback-2026-07-01` header.